A team lead has several tool servers in the project's `.mcp.json`, the file where Claude Code keeps project-scope MCP (Model Context Protocol) servers. One older Java server rejects Claude Code's elicitation capability, and she is unsure where the workaround flag belongs.

`bareElicitationCapability` is set per server, inside that server's own entry:

```json
{
  "mcpServers": {
    "inventory": {
      "type": "http",
      "url": "https://mcp.example.com/mcp",
      "bareElicitationCapability": true
    }
  }
}
```

The flag is for servers on Java MCP SDK 0.11.0 through 0.17.0, which can't parse the `form` and `url` elicitation modes in Claude Code's handshake. It works on stdio, `sse`, `http`, and `ws` entries and needs Claude Code v2.1.281 or later. After she restarts Claude Code, `/mcp` lists `inventory` as connected. Once the server moves to Java MCP SDK 0.17.1 or later, she removes the field.